**Q: One of our teams uses Claude through AWS and another through Google Cloud. Where do their API requests actually go, network-wise?**

In both cases they go to the cloud provider's endpoint, not to Anthropic's inbound IP addresses (the ranges used to reach the Claude API directly).

For Claude Platform on AWS, the endpoint is:

```text
aws-external-anthropic.{region}.api.aws
```

Replace `{region}` with the AWS region of the team's workspace. The hostname resolves to [AWS IP address ranges](https://docs.aws.amazon.com/vpc/latest/userguide/aws-ip-ranges.html).

For Claude Models on Google Cloud (Anthropic managed), requests go to Google Cloud's gateway, `claude.googleapis.com`, and the gateway forwards them to Anthropic.

An egress rule for Anthropic's inbound ranges, such as `160.79.104.0/23`, doesn't apply to either team's API requests.